# Shell and Environment Behavior Compared: Before and From Claude Code 2.1.314

Claude Code version 2.1.314 changed how several environment variables, shell details and hook patterns behave. The table shows each item with what it does from that version on.

| Item | From 2.1.314 | What differs |
|---|---|---|
| `FORCE_HYPERLINK=false` (also `no` and `off`) | Turns hyperlinks off | These values used to turn hyperlinks on |
| `which` in the Bash tool's shell | Is the system command or the zsh builtin | Any inherited `which` alias or function is cleared |
| `git grep` on macOS | Uses the C locale in most commands that Claude runs | Avoids a reported memory leak |
| Hook `if` condition `Monitor(tail *)` | Matches the Monitor tool's shell commands | Works as `Bash(tail *)` does for Bash |
| `CLAUDE_CODE_DISABLE_CFC_PROMPT` in VS Code | Also stops the extension adding the Claude in Chrome instructions | Browser tools remain available |

Some rows carry limits. The `git grep` change is specific to macOS and covers most of the commands Claude runs, which is not all of them. The leak it works around was reported in macOS's regex library and involves files that aren't valid UTF-8.

The `which` change has a second half: the Bash tool's shell also stopped passing exported `which` and `unsetenv` functions on to commands.

The VS Code row removes text and leaves capability alone. With `CLAUDE_CODE_DISABLE_CFC_PROMPT`, the Claude in Chrome instructions stay out of a session's messages while the browser tools can still be used.